Check two features of your agent before moving its Claude Managed Agents sessions (a beta feature) onto per-session Kubernetes pods. If the agent relies on memory stores, the pods handle them with the default sync settings. If it relies on custom tools, the pods can't serve them. These limits describe the sandbox pods of Anthropic's `cma-sandboxes` Helm chart, each of which runs the `ant` CLI worker.